The Rate Limits API gives programmatic access to Claude API rate limits. It reads an organization's current rate limits, reads the current rate limits of its workspaces, and sets workspace rate limits. A workspace limit is a lower cap that protects workspaces from overuse, and it can't raise the organization's limits. Configuring rate limits per workspace is not available on Claude Platform on AWS.